**`project_info` result of the `Projects` tool**

`project_info` is one method of the `Projects` tool in the TypeScript Agent SDK. Its output describes the project with `name`, `description` and `instructions`, and lists the project's docs in `docs`, each with a `path` and a `created_at` that may be null. The `files` and `sync_sources` arrays are optional. A `knowledge` object reports `knowledge_size` and `max_knowledge_size`.

```typescript
{
  method: "project_info";
  notice?: string;
  name: string;
  description: string;
  instructions: string;
  docs: Array<{ path: string; created_at: string | null }>;
  files?: Array<{ path: string; file_kind: string; created_at: string | null }>;
  sync_sources?: Array<{ type: string | null; config: Record<string, unknown> }>;
  knowledge: { knowledge_size: number; max_knowledge_size: number };
}
```